A developer building on the Messages API may want Claude to search the web, but only across a chosen list of sites. Anthropic provides a tool for this, the web search tool, which can be restricted to the sites the developer selects. Claude Academy's course "Tool use with the Messages API" shows how to give Claude this tool, alongside other Anthropic-provided tools such as code execution.